**Add managers** is the control for naming Claude Tag channel managers on the Enterprise plan. It's in the header of a channel's page, reached through **Claude's access > Channels**. After selecting it, search for people and groups and select each one to add. The Slack channel has to be a public or private channel, and one missing from the list needs Claude added to it in Slack first. Owners can add managers, as can a Claude Tag admin whose role also sets **Identity & Access** to **Can manage**.